Instant quotes on tile and vinyl flooring, available for ZIP codes in the contiguous US, are one of the things a Claude user can get through a marketplace plugin. The same plugin supplies shortlists and product specs, and it says where each tile or flooring product can go. Its name in the claude.com marketplace is Flume.